# Porting note: taking Managed Agents outcomes beyond the Claude API

A team has been running outcomes on the Claude API and now wants the same workflow on a cloud platform. An outcome is the Claude Managed Agents feature in which a session receives a description of the desired result plus a rubric, and a separately provisioned grader scores the agent's work until the target is met or the iterations run out. These four points describe what the team finds on each platform.

**Where the feature exists.** Three platforms offer outcomes: the Claude API, Claude Platform on AWS, and Claude Models on Google Cloud (Anthropic managed).

**Which API carries it.** On all three, the entry point is the Managed Agents API. That API is marked beta and lists all models as supported.

**How mature it is.** The move changes nothing about status. A developer on Claude Platform on AWS, or on Claude Models on Google Cloud (Anthropic managed), gets outcomes as a beta feature, exactly as a Claude API developer does.

| Platform | API | Status |
| --- | --- | --- |
| Claude API | Managed Agents | Beta |
| Claude Platform on AWS | Managed Agents | Beta |
| Claude Models on Google Cloud (Anthropic managed) | Managed Agents | Beta |

**Whether a model change helps.** It does not. Swapping `claude-sonnet-4-6` for `claude-opus-5-5` leaves outcomes in beta, because the beta label covers every model.

The required beta header is `managed-agents-2026-04-01`. A beta header is how Claude Platform opens experimental features and new model capabilities to developers before they join the standard API, so the port should carry this value over unchanged.